# How-To: Matching Claude for Financial Advisors Connectors to Prospecting, Meetings and Fund Questions

Claude for Financial Advisors, from Anthropic, offers connectors that let Claude access the tools an advisor uses. These steps show which connector suits each stage of work, from finding prospects to answering questions after a meeting.

1. **Review outreach results.** Use FINNY, the growth and prospecting platform, to bring campaign results into Claude by channel and by sequence step.

2. **Build or improve a prospect list.** FINNY offers two routes: enrich a prospect list from the CRM (customer relationship management system), or upload a new list directly in Claude.

3. **Gather context before a client meeting.** Nevis, the AI platform for wealth management, draws on client information from meetings, documents and communications. Jump, an AI platform for financial professionals, supplies client context in the form of meetings, documents and tasks.

4. **Look up fund details.** For Franklin Templeton funds, its connector provides publicly approved information on funds and share classes: performance, fees, NAV (net asset value), holdings, distributions and fund documents. Franklin Templeton's published market and investment insights are also available through it.

5. **Prepare next steps and follow-up.** Jump-built skills prepare next steps, which are meant for the advisor's review. A skill is a workflow that helps with a specific task. Nevis supports follow-up as well as meeting prep.

6. **Consider the practice as a whole.** Invesco's connector, named Invesco for Advisors, brings portfolio intelligence and practice management insights into Claude.